**Planning a short trial of customer-owned storage on Claude Platform on AWS. Is teardown clean afterward?**

*The idea is to attach an S3 bucket to one workspace for a few weeks, then delete the destination and the bucket once we've evaluated EFS.*

Adjust the plan before you attach anything. On Claude Platform on AWS, a storage destination for Enterprise Frontier Safeguards (beta) can't be deleted once a workspace has used it. After you take the Amazon S3 bucket off the workspace, it keeps showing as **Draining**, the status for a bucket that a workspace used before and none uses now.

Plan to keep the bucket and Anthropic's access to it. That includes its versioning, lifecycle rules, KMS key and IAM roles. Talk to your Anthropic account team before removing any access.